A museum's audio-guide chatbot was prototyped directly on the Claude API, with long visitor conversations summarized automatically. The museum's IT group now wants production to run through its existing Google Cloud account, and the developer must confirm the summarizing feature exists there.

The feature is threshold compaction, in which the API summarizes older context once input tokens reach a threshold. It is available on Claude Models on Google Cloud in both the Anthropic managed and Google managed forms. The complete platform list is:

- Claude API
- Amazon Bedrock
- Amazon Bedrock (bedrock-runtime)
- Claude Platform on AWS
- Claude Models on Google Cloud (Anthropic managed)
- Claude Models on Google Cloud (Google managed)
- Microsoft Foundry

Its status is beta on every one of them. The beta header is `compact-2026-01-12`, and Messages API requests opt in with a `compact_20260112` edit.